**Q: Got code for showing the people who were already on camera when I join a Zoom Video SDK web session?**

The Zoom plugin for Claude gives this pattern in its video-rendering guide. It waits 500 ms for the participant list to populate, loops over `client.getAllUser()`, skips your own `userId`, and attaches video for anyone whose `bVideoOn` flag is true:

```javascript
async function renderExistingParticipants() {
  await new Promise(resolve => setTimeout(resolve, 500));

  const participants = client.getAllUser();
  const currentUserId = client.getCurrentUserInfo().userId;

  for (const participant of participants) {
    if (participant.userId === currentUserId) continue;

    if (participant.bVideoOn) {
      const element = await stream.attachVideo(
        participant.userId,
        VideoQuality.Video_360P
      );
      const container = document.getElementById(`video-${participant.userId}`);
      if (container) {
        container.appendChild(element);
      }
    }
  }
}
```

Call it after you have joined and started your own video. It is needed because `peer-video-state-change` events don't arrive for participants whose video was on before you joined.